**How to review sharing and feature settings before a Claude Enterprise launch**

Several admin controls in Claude Enterprise determine what members can do. Reviewing them in order keeps the decisions consistent, because some depend on roles.

1. **Assign member roles.** Claude Enterprise has four permission levels: Primary Owner, Owner, Admin and User. These set each member's baseline permissions. On Enterprise plans, custom roles assigned to groups also control feature access group by group.

2. **Choose a project sharing policy.** Projects are persistent workspaces that hold conversations, reference files and custom instructions. Administrators can turn off project sharing or turn off public projects, and they can apply the choice to the whole organization or by role.

3. **Review the artifact settings.** Artifacts are a form of content that Claude makes and that members can edit and share. On Team and Enterprise plans, admin settings determine which templates members can use and who can share outside the organization.

4. **Decide on user feedback.** An admin setting governs whether feedback from users is shared with Anthropic.

5. **Decide on Cowork.** Cowork is Claude's desktop agent mode. Administrators enable it and configure it for their organization.

6. **Check the visual content controls.** Admin controls cover the features that generate visual content, a category that includes outputs such as charts and diagrams.

These choices are worth revisiting as usage grows. Project visibility defaults are one of the items to review again when Claude expands to more teams.